**Q: Once I withdraw a tool partway through a Claude conversation, is it gone for good? I'd like it back a few turns later.**

It can come back. In the Messages API's mid-conversation tool changes beta, a removed tool can be re-offered or defined again later with a `tool_addition` block in a `role: "system"` message. Defining it with a full definition needs the `inline-tools-2026-09-15` beta header.

That header doesn't change how removal is written. A `tool_removal` block still takes a reference rather than a definition:

```json
{
  "role": "system",
  "content": [
    {
      "type": "tool_removal",
      "tool": { "type": "tool_reference", "name": "db_query" }
    }
  ]
}
```

The withdrawal applies from that point in the conversation onward.